**"Draft the incident postmortem" (Claude Academy use case)**

"Draft the incident postmortem" is a Claude Academy use case built on Claude Cowork. It shows how to have Claude turn an incident channel into three things: a timeline of events, a root cause, and a list of action items. The use case is filed under Engineering, so its audience is engineering teams, and its listed time is about 10 minutes.